**When a custom output style's settings seem to be missing**

A custom output style in Claude Code (a Markdown file with YAML frontmatter followed by instructions) can load while its settings have no effect. If a single setting does nothing, the field name may be misspelled, since Claude Code skips such a field silently. If the style appears under its file name and none of the fields apply, the YAML between the `---` markers may have failed to parse, which doesn't stop the style from loading. The command that reveals that parse error is:

```bash
claude --debug
```